**`plugin_limit_exceeded` (Claude Tag API)**

`plugin_limit_exceeded` means that a request adds a plugin to a Bundle and holds more than 200 distinct IDs in `plugin_ids`. The Claude Tag API, in beta and available only to Claude Enterprise organizations, returns it with status `400`:

```text
plugin_ids: must hold at most 200 distinct entries when it adds one
```

Resend the request with 200 distinct IDs or fewer.